**Q: Writing a handler for a non-blocking Claude stream in Java. I went looking for separate success and failure methods to override. How do I tell the two outcomes apart?**

One method covers both. With the Anthropic Java SDK, you pass `subscribe()` an `AsyncStreamResponse.Handler` and override `onNext` for each chunk and `onComplete` for the end of the stream. The `onComplete` argument is an `Optional<Throwable>`. A present value means that the stream failed, and an empty one means that the chunks ran out normally.

```java
client.async().messages().createStreaming(params).subscribe(new AsyncStreamResponse.Handler<>() {
    @Override
    public void onNext(RawMessageStreamEvent chunk) {
        IO.println(chunk);
    }

    @Override
    public void onComplete(Optional<Throwable> error) {
        if (error.isPresent()) {
            throw new RuntimeException(error.get());
        } else {
            IO.println("No more chunks!");
        }
    }
});
```

The imports are `com.anthropic.core.http.AsyncStreamResponse`, `com.anthropic.models.messages.RawMessageStreamEvent` and `java.util.Optional`.